**How an `sshHostCommands` entry appears to users**

An `sshHostCommands` entry, which lets Claude Desktop create a remote machine by running an organization's command, shows up in Desktop's environment selector under its name. For an entry named `Dev box`, the item reads **Create Dev box** and sits under **SSH** or **Other machines**. It doesn't appear while local sessions are off, and it needs the version and account that the settings reference lists.